Osvaldo, on call for a streaming company, has restarted the upgraded proxy on its VM. The restart command returned silently, and he wants better evidence before closing the ticket.

Claude Code's self-hosted Agent Proxy has two checks for this moment. The first is a `/readyz` request, which should print `200` within about 30 seconds:

```bash
curl -s -o /dev/null -w '%{http_code}\n' http://127.0.0.1:8081/readyz
```

The second is `doctor`, run as the proxy's account with the account and path from his systemd unit:

```bash
sudo -u agent-proxy -H /var/lib/agent-proxy/.local/bin/claude self-hosted-agent-proxy doctor --key-file /etc/agent-proxy/agent-proxy-key
```

Its `pinned version:`, `API:`, and `proxy on this machine` lines should each show a check mark. If the unit sets `XDG_DATA_HOME`, Osvaldo adds `env XDG_DATA_HOME=<path>` after `-H` in the `doctor` command.